The `--bg` flag in Claude Code, which sends a new session straight to the background, is recognized by its position. A whole argument counts as the flag only where a flag can stand: it must come before any bare `--` separator, and it must not sit where another flag expects its value. Put the flag first:

```bash
claude --bg "<prompt>"
```

When the position is ambiguous, for example after a run of combined short flags, Claude Code starts nothing and exits with `Couldn't tell whether --bg is a flag or text here`.